An `unreadable` answer in `sensitivity_labels.type` means an upload can hold a Microsoft Purview label that Anthropic couldn't read. In the beta file checks of Claude Enterprise Inference hooks, an AI security server that denies it blocks these files, which may be harmless:

- Old Office files with no label.
- Encrypted newer Office files, and PDF files that need a password or key, if they have no readable label.
- Files with any other `unreadable` reason, such as damaged files.

Allowing the answer lets a file get past the label rule, because a person can cause it, for example through encryption.